# Comparing the Three Agents of the Feature Development Plugin

Three specialized agents ship with Anthropic's Feature Development Plugin for Claude Code. Each one is triggered automatically in a single phase of the 7-phase `/feature-dev` workflow, and each can also be invoked manually.

| Agent | Automatic trigger | Purpose | Manual use |
|---|---|---|---|
| `code-explorer` | Phase 2 (Codebase Exploration) | Deeply analyzes existing features by tracing execution paths | When exploring code |
| `code-architect` | Phase 4 (Architecture Design) | Designs feature architectures and implementation blueprints | For architecture design |
| `code-reviewer` | Phase 6 (Quality Review) | Reviews code for bugs, quality issues and project conventions | After writing code |

The agents differ most in what they look at. `code-explorer` studies code that already exists. Its focus areas are entry points and call chains, data flow and transformations, architecture layers and patterns, dependencies and integrations, and implementation details.

`code-architect` plans the feature that is to be built. It focuses on codebase pattern analysis, architecture decisions, component design, an implementation roadmap, and data flow and build sequence. Data flow therefore appears on both lists: the explorer pairs it with transformations, while the architect pairs it with the build sequence.

`code-reviewer` checks code once it is written. It covers compliance with project guidelines (CLAUDE.md), bug detection and code quality issues. It is the only agent of the three whose focus areas include confidence-based filtering: according to the plugin's README, it only reports high-confidence issues of ≥80.